**Q: My plugin hooks `tool.judge` and sometimes asks or denies. Under sec-default, which of its answers survive?**

`tool.judge` is the Claude Code event that fires where auto mode is about to ask its classifier. With the sec-default mod seated, your plugin's deny stands. Its ask loses to a deny, and its rewording loses to a verdict from a built-in or an organization's plugin. Where the classifier gave no verdict, your plugin's ask stands, unless a host answers it or a ceiling (an organization's ask cap) caps the tool. A held block goes on as the classifier's own, so what can follow a block with no plugin loaded can follow it here, and your plugin's ask is not kept for it.